**Which sessions can act immediately once a pause is lifted**

Work can start with no delay when a self-hosted Claude Managed Agents agent is unpaused, if it comes through the session of a coordinator that uses the agent as a subagent. The agent's own sessions hold still by comparison. Three things can set one going: an incoming message, a reply to a call that was left open, or the end of a workflow run belonging to the session.